A data engineer at a logistics company loads Claude spending caps into a warehouse table keyed on user ID, and the load fails with duplicate keys. The data comes from List Effective Spend Limits (`GET /v1/organizations/spend_limits/effective`), a beta organization endpoint of the Claude API available to Claude Enterprise organizations and not to Claude Console ones. Its `data` array holds `BetaSpendSummary` objects, and each object stands for one member and one period (daily, weekly or monthly) for which that member resolves a limit. Someone with both a daily and a monthly limit therefore appears twice. Keying the table on member plus `period` fixes the load. The columns to create match the nine fields of a row: `actor`, `amount`, `auto_raise`, `currency`, `period`, `period_to_date_spend`, `scope`, `source` and `spend_limit_id`.